**Which Claude API customers get their address from the payment method**

For some Claude API customers, the address used to calculate taxes comes from the payment method on file. This link applies to self-serve API accounts in usage tiers 1-4. If such a customer's primary business location differs from the payment method's address, the route to a separate billing address is Anthropic's Support team, which asks for documentation verifying that location.